Seven days to resolve a critical (`P0`) bug and 2 business days to triage an issue are the response times expected of the top class of Model Context Protocol (MCP) SDKs. The same class must pass 100% of the applicable required conformance tests and have new protocol features implemented ahead of the release of a new spec version, with the timeline settled for each release based on how complex the features are. These are requirements of MCP SDK Tier 1, named Fully Supported.